A first-year analyst at an advisory firm was asked on a Monday morning to model a proposed acquisition before a client meeting. She had Anthropic's Investment Banking plugin installed and wanted to know which of its commands covered this work.

The command she needed is `/merger-model`. The plugin belongs to Anthropic's GitHub repository anthropics/financial-services, and its README lists this command with the description "Accretion/dilution M&A analysis," where M&A means mergers and acquisitions. The command's own file describes its job as "Build an accretion/dilution merger model."

That file is plugins/vertical-plugins/investment-banking/commands/merger-model.md. To load the plugin, the README gives this command:

```bash
claude --plugin-dir /path/to/investment-banking
```

Copying the plugin to the project's `.claude-plugin/` directory is the alternative. With the plugin loaded, she runs `/merger-model` for the deal she has been assigned.